One default prompt for threshold compaction (beta automatic summarization in the Claude Messages API, enabled by the `compact_20260112` edit) opens with the line "You have written a partial transcript for the initial task above." It then explains that the summary exists for continuity, because the raw history may not be accessible and will be replaced by the summary. Claude is asked to record anything helpful, including the state, next steps and learnings, and to wrap the result in a `<summary></summary>` block. Defaults vary by model, so this wording is one example.